Lena maintains her team's knowledge base and wants to save a Claude project document to disk under its own name, with its text inside. Her workaround so far has been to copy the text by hand and type a name for each file.

One call to the Compliance API's Get project document content endpoint, `GET /v1/compliance/apps/projects/documents/{document_id}`, supplies both pieces. The response field `content` is a string with the document's text, and `filename` is a string with the document's filename. In the example response, those two fields read:

```json
{
  "content": "# Design notes\n\n- Item one\n- Item two\n",
  "filename": "design-notes.txt"
}
```

Lena's script can parse the JSON, create a local file named after `filename` (here `design-notes.txt`), and write the value of `content` into it.